"Stop the agent, wait, try again" is the retry loop in a catalog-translation tool, and it never succeeds. The conversation reports that it is waiting for input, yet each attempt to change its tools is rejected.

Claude Managed Agents (beta, header `managed-agents-2026-04-01`) has a second condition for updating a session's agent configuration besides the `idle` status: no workflow run may be open. A run counts as open whether it is running or paused, and while one is, the update returns a 400 error even on an `idle` session. The loop's `user.interrupt` event doesn't help, because an interrupt doesn't end a run.

The developer has two options. One is to send a `user.message` event that asks the agent to stop its runs. The other is to wait until every run has ended. After either, the update can be sent to the `idle` session.